Iterating on an agent's specification against a set of target outcomes and a bar to build toward is known as "hillclimbing," and evals are what supply those outcomes and that bar. Evals are also how a team gains confidence ahead of any production launch, when they run on realistic data and pass through the gateway and runtime that the agent will use in production. This guidance is Anthropic's, from the article "Don't let infrastructure slow down your agent build."